**Q: I noticed transcripts for my test-split cases sitting in `vN/traces/` next to the train ones. Doesn't that contaminate the hill-climb?**

Their presence on disk is intended. When hill-climbing a Claude-powered app on an eval, the runner saves every case's transcript, test cases included, since the report and the final before/after pairs need them.

The wall between train cases (the ones read while iterating) and test cases (held out for the score that counts) is enforced at hand-off. The Analyze step, which studies failures and proposes the next change, passes along only the train files. What you should check is which files reach the analyzer, and you should leave the test traces where they are.